Seeing `Reconnected to plugin:telegram:telegram` in Claude Code means the Telegram channel's MCP server has started with your bot token. The channel, part of the research preview, is the plugin that pushes Telegram messages into an open session. That confirmation follows `/mcp reconnect plugin:telegram:telegram`, typed at the Claude Code prompt. One step comes before it: for bot messages to get through to the session, quit Claude Code and launch it again as `claude --channels plugin:telegram@claude-plugins-official`.